**`allowed_domains` or `allowed_hosts`? Claude Managed Agents, `limited` networking, `web_fetch` on, and I have the site list ready.**

Use both. The two lists belong to different objects. `allowed_domains` is a setting of the web tool, placed on its entry in the `configs` of `agent_toolset_20260401`. `allowed_hosts` belongs to the environment. When the environment's `networking` is `limited` and you enable `web_fetch` or `web_search`, sites that you know in advance go in the tool's `allowed_domains` and in the environment's `allowed_hosts` too. For an agent that reads a project's docs site and its status page, both sites appear in each list. The second list comes into play because `limited` is the one `networking` choice that restricts the web tools.